# Who supplies what in a Workload Identity Federation exchange

Authenticating to the Claude API without an API key involves four parties, and knowing which one owns each input shortens debugging.

**The organization's admin** creates the trust rules in the Claude Console ahead of time. Three resources are needed before a workload can federate: a service account (the identity to act as), a federation issuer (the registered OpenID Connect provider), and a federation rule (the conditions that connect the two).

**The identity provider** signs the workload's JWT and makes its public keys available as a JWKS. With the default JWKS source, `discovery`, the provider serves `/.well-known/openid-configuration` at its issuer URL. With `explicit_url`, the admin points Anthropic at the JWKS endpoint directly. Whatever URL Anthropic fetches must be `https` on port 443, with a public DNS hostname that resolves to public IP addresses. An endpoint on port 8443 does not qualify, and neither does a bare IP address. For a provider with no public reachability, the admin uploads the keys with `inline`.

**The client** sends the JWT to `POST /v1/oauth/token` and specifies the federation rule, since Anthropic evaluates rules by ID. The client may also owe a workspace:

| Rule is enabled for | What the request needs |
|---|---|
| One workspace | Nothing extra, because the token is scoped to that workspace |
| Several workspaces | `workspace_id` set to one of them, or the exchange fails |
| All workspaces | `workspace_id` set to one of them, or the exchange fails |

**Anthropic** verifies the JWT against the issuer's keys and the rule's match conditions. It then returns a short-lived `sk-ant-oat01-...` access token bound to the rule's service account, provided that the account is a member of the token's workspace.